**Lesson: five questions that define what a Claude Managed Agents session can do**

An agent's abilities in Claude Managed Agents come from several separate features. Each one answers a different question.

1. *What does the session run?* It runs an agent configuration, which bundles the model, the system prompt, the tools, the MCP servers and the skills. A configuration is reusable and versioned. You can create, configure and test agents visually in the Console agent builder, which is part of the Claude Console.

2. *Which tools come built in?* The agent toolset supplies eight: bash, read, write, edit, glob, grep, web fetch and web search. The agent uses them in its sandbox.

3. *Where do tools and code execute?* One option is a cloud sandbox, an isolated Linux container on infrastructure that Anthropic manages.

4. *May a given tool call proceed?* Permission policies decide that. A call can be allowed, can wait for your approval, or can be checked by the server. The policies apply to all three kinds of tool: built-in, MCP and custom.

5. *Whose credentials reach third-party services?* Vaults hold per-user credentials. You register a credential once and then reference it by ID at session creation. For an OAuth-protected MCP server that the agent should call as itself, workload authorization grants are available. These signed grants are short-lived and leave you with no secret to store.

Consider an agent that summarizes a user's tickets from a tracking service. Its configuration includes the tracker's MCP server, a vault holds that user's credential, a permission policy makes calls to the MCP tools wait for approval, and the write tool saves the summary inside the cloud sandbox.